How much can one agent job take in? A developer at a wholesale distributor asks this before designing a catalogue audit. Each audit covers about 600 supplier price sheets, plus three code repositories: the importer, the storefront and the shared validation rules. Peak season may double the number of sheets.

In Claude Managed Agents, files and GitHub repositories are attached to a session as resources. A session accepts at most 999 file resources, so the usual 600 sheets fit. A peak-season load of 1,200 does not, and the developer has to split it across sessions or merge sheets before uploading them through the Files API.

The repositories need no workaround. Multiple GitHub repositories per session are supported, so all three can be attached as separate `github_repository` resources without being merged into one.